A platform engineer named Tomás wants to decide which lists of trusted certificate issuers Claude Code consults on his machine, and he would like the choice saved in a file so he doesn't retype it in every terminal.

The Claude Code environment variable `CLAUDE_CODE_CERT_STORE` controls this. Its value is a comma-separated list of sources, and two values are recognized: `bundled`, the Mozilla Certificate Authority (CA) set that ships with Claude Code, and `system`, the operating system's trust store. When nothing is set, the value is `bundled,system`, so both are trusted.

Tomás can export the variable in his shell before launching Claude Code. For terminal sessions, he can also put it in the `env` block of `~/.claude/settings.json`:

```json
{
  "env": {
    "CLAUDE_CODE_CERT_STORE": "bundled,system"
  }
}
```